While debugging a greenhouse-monitoring assistant, a Ruby engineer writes a quick script to print the ID and kind of everything attached to one agent run. The script assumes that every entry has an ID, and that assumption is wrong for one kind.

In Claude Managed Agents, the things attached to a session, such as files, are called resources. The Ruby SDK lists them with `client.beta.sessions.resources.list(session.id)`, and the entries arrive in `.data`. A memory store entry is the exception: it has no `id`. Code that reads IDs should skip it by checking the type first.

```ruby
listed = client.beta.sessions.resources.list(session.id)
listed.data.each { |entry| puts "#{entry.id} #{entry.type}" unless entry.type == :memory_store }
```

The comparison uses the Symbol `:memory_store`, with a leading colon, rather than a string.